A cleanup script that counted on the Claude Skills API to reject deletion of a Skill that still had versions loses that safety net after leaving the `skills-2025-10-02` beta. The 400 error belonged to the beta behavior; without the header, the Skill and all its versions go at once. Staying on `client.beta.skills` after migrating doesn't restore the refusal, since it deletes the same way as `client.skills`. Put your own guard in front of each call to `DELETE /v1/skills/{skill_id}`.